Two designers who code, Ravi and Elena, use the same `.worktreeinclude` file, which lists gitignored files for Claude Code to copy into each new worktree, a separate checkout. It contains this line:

```text
**/.claude/skills/*.md
```

Their `.claude/` directory is gitignored as a whole. Elena's worktrees receive the Markdown files, while Ravi's don't, and he hasn't updated Claude Code in a long time.

The version explains the difference. Before v2.1.239, Claude Code copied files out of a wholly ignored directory for a pattern starting with `**/` only when the directory itself matched the pattern. From v2.1.239, it also copies them when the first name after `**/` is one of the names in the directory's path. Here that first name is `.claude`, so Elena's newer version finds the files. Ravi gets the same result by moving to v2.1.239 or later.